Every request from a sailing school's quiz generator repeats the same long knot-and-rigging handbook, and the developer wants to mark that block for reuse. He also spotted a family of class names starting with `StructuredMessage`. Guessing that both were pre-release, he searched the beta packages and came up empty.

Both are non-beta in the Claude API Java SDK. `CacheControlEphemeral`, the type that marks a cached block, sits in `com.anthropic.models.messages`, and so do the `StructuredMessage*` classes. Types in that package go with `client.messages()`.

```java
import com.anthropic.models.messages.CacheControlEphemeral;
import com.anthropic.models.messages.MessageCreateParams;
```

The quiz generator can therefore stay on `client.messages()`, with no switch to `client.beta().messages()` for the sake of these types. Its `MessageCreateParams` import must also be the non-beta one, because the beta package has a class of the same name.